Before swapping an agent's model from Opus to Sonnet or Haiku, a developer should confirm that the new version still accepts an advisory token amount for the agentic loop. On the Claude API, five Opus versions do (4.7, 4.8, 5, 5.5 and 5.6). The other two families offer three choices in total, and no further Sonnet or Haiku version is listed. For task budgets, the beta set with `output_config.task_budget` in the Messages API, those choices are Claude Haiku 5.5, Claude Sonnet 5.5 and Claude Sonnet 5.6.